presentation-brief is a skill that comes with Presentations & Slides Design - Automations.app, a plugin listed in the Claude marketplace. It takes a rough presentation request and, in the listing's words, turns it into "a decision-ready brief." The brief covers six items: audience, purpose, context, deck type, output format and scope.